**Which ZoomInfo tools can Claude call through the ZoomInfo plugin?**

Claude orchestrates several kinds of ZoomInfo tools through the plugin. Search tools find companies and contacts. Enrichment tools add firmographics (descriptive data about a company) and verified contact details to either a company or a contact. Lookalike tools use ML similarity matching to find similar records. Other tools surface buyer intent and real-world business scoops, and Claude can also get AI-ranked contact recommendations. The plugin's listing in the Claude marketplace gives an enrichment example among its sample prompts: "Enrich jane@acme.com with a verified title, phone, and company."